An external key whose user profile ID is incorrect or absent can be deleted and the customer's key added again, provided that no workspace is using it. The ID is in `user_profile_id`. C# and Go spell the field `UserProfileID`, PHP uses `userProfileID`, and Java uses `userProfileId`. A platform that offers Enterprise Frontier Safeguards (EFS) on Claude Platform can use this fix when attaching a customer's key fails with `key_profile_mismatch`.